# Decision Guide: Chat, Design and Knowledge Base Connectors for the Marketing Plugin

This guide covers three connector categories in the marketing plugin from Anthropic's GitHub repository anthropics/knowledge-work-plugins. The plugin's files refer to each category by a placeholder, and the tool behind it is connected through an MCP server.

**The governing rule.** Specific MCP servers come pre-configured in the plugin's `.mcp.json` file, yet any MCP server in the same category works. The choice in each category is between an included server and another one of the same kind.

## Chat (`~~chat`)

- If your team uses Slack, that is the server the plugin includes.
- If your team uses Microsoft Teams, it is the other option the plugin names for chat.

## Design (`~~design`)

- If your designers work in Canva or in Figma, both are included servers.
- If they work in Adobe Creative Cloud, it is listed as another option rather than as an included server.

## Knowledge base (`~~knowledge base`)

- If your documents are in Notion, the included server matches.
- If they are in Confluence or Guru, both are named as other options.

## If your tool is not named

The products listed as other options do not close the list. A chat, design or knowledge base tool that goes unnamed can still fill the placeholder, provided it has an MCP server in that category.

## Two sample outcomes

A team on Slack, Figma and Notion is covered by included servers in all three categories. A team on Microsoft Teams, Adobe Creative Cloud and Confluence uses an alternative in each.